**Q: I work on a remote box over SSH and often pick up old conversations with `/resume`. The export's last screen lists those Code sessions. Are they lost once I switch machines?**

The conversations aren't lost. A Claude Desktop on third-party (3P) export doesn't move Code sessions resumed from an SSH host, meaning sessions that continue a conversation you selected with `/resume`, and it lists them on its last screen. Their conversations are saved on the SSH host, so you can continue one on the new device by resuming the session that is saved on the host.

Your other Code sessions on an SSH host don't move with the export either. They stay on the old device, where you can still open them.